Halfway through a test of his invoicing app, Rafael notices Claude heading into the wrong menu. He wants it to halt right away, and his first instinct is to grab the mouse.

A key does the job. Rafael is running computer use in the Claude Code CLI, where Claude clicks and types in apps he has approved on macOS. The feature is included with Pro, Max and Ultra plans and is in public beta for Team and Enterprise. He can stop Claude at any time:

1. Press `Esc` in the terminal.
2. If Claude has full control of the screen, pressing `Esc` in an approved app also works.
3. If Claude keeps working, press `Ctrl+C` in the terminal.

The terminal window stays visible while Claude has full control, so Rafael can still reach it.